A script that needs the findings of a Claude Code ultrareview, the cloud code review in research preview, must use a command that waits for them. Running `claude -p '/code-review ultra'` fails that test wherever ultrareview is available: Claude Code starts the review in the cloud and then exits before results arrive, and if usage credits would be billed, the run may end with no review launched. The command built to block until the findings are ready is `claude ultrareview`.